**Q: I keep seeing "tool use" mentioned alongside Claude. In plain terms, what does it add?**

Tool use is how Claude reaches information from the outside world. A language model learns what it knows during training, and tools extend Claude's capabilities past that point. Your application tells Claude how extra data can be obtained from external sources. When a question calls for that data, Claude asks for it, and your application supplies it. Live weather conditions or a record stored in your database can then become part of Claude's answer, even though Claude never saw them while it was being trained.